The steps for "Your own CA" on a Helm install of a Claude Enterprise MCP tunnel run in a fixed order:

1. Create a certificate authority (CA) for this tunnel only.
2. Add the CA to the tunnel, together with an Owner.
3. Give the CA to the setup component: replace the `certificates` block in `values.yaml`, then create the Secret from the directory that holds both files.
4. Move `ca.key` to your secrets manager.

Step 3 uses these two pieces:

```yaml values.yaml
certificates:
  caSecret: tunnel-ca
```

```bash
kubectl -n mcp-tunnel create secret generic tunnel-ca \
  --from-file=ca.crt --from-file=ca.key
```